A quote-extraction prompt can give Claude a fallback for the case where nothing in the document fits. An example that audits a privacy policy for GDPR and CCPA compliance does so in step 1, then restricts the analysis in step 2:

```text
1. Extract exact quotes from the policy that are most relevant to GDPR and CCPA compliance. If you can't find relevant quotes, state "No relevant quotes found."

2. Use the quotes to analyze the compliance of these policy sections, referencing the quotes by number. Only base your analysis on the extracted quotes.
```

Numbered references and the final restriction keep the analysis grounded in the policy's real wording, which reduces hallucinations.